Who leads the market, where the researched company ranks, what uniquely differentiates it and what threatens it competitively are the four insights to document about competition. They follow a framework that assesses switching costs and network effects, lists the company's advantages and vulnerabilities, and places competitors along dimensions like price, features and scale. Both the framework and the insights belong to Step 4, Competitive Intelligence, of company research in the initiating-coverage skill, found in the equity-research plugin of Anthropic's GitHub repository anthropics/financial-services.